Grafana Assistant, the Claude-powered assistant from Grafana Labs, addresses a problem set out in Anthropic's Grafana case study. Observability means processing millions of daily data points that need analysis and understanding. Traditional approaches required deep technical expertise to write queries, create dashboards and navigate complex workflows. The case study says this expertise barrier often locked valuable insights away from the teams that needed them most.